An architecture studio on a Claude Team plan is starting a learning month. Marek, who organizes it, wants staff to be able to question Claude while they work through lessons in Claude Academy, and he needs to know whom to ask and whether there is a deadline.

The control he wants is the "Claude in Academy" setting, which decides whether members can ask Claude questions in Academy and use the lesson tools that make diagrams or quiz them on a passage. For Team and Enterprise plans, the organization's Primary owner or an Owner can change it. The setting is in Admin settings > Claude Academy.

Marek should send his request to someone who holds one of those two roles. The setting can be changed at any time, so an Owner can turn it on for the learning month and change it again later.